**Knowing whether a permissions list is complete**

After listing a role's permissions through the Claude API, a client needs to know whether records remain and how to reach them. The List Compliance Role Permissions response (from `GET /v1/compliance/organizations/{org_uuid}/roles/{role_id}/permissions`) covers both points. Whether further records lie beyond the current result set is reported by the boolean `has_more`. The token to send as the `page` query parameter on the following call is found in `next_page`, which is a string or null.